# A pairing session on trimming imports for `anthropic` Python SDK 1.x

**Mara:** This module configures our `anthropic` Python client, and it starts with `import httpx`. SDK 1.x uses the `httpx2` fork, so do I just alias it?

**Dev:** You could. When a module uses `httpx` for nothing but the SDK, writing `import httpx2 as httpx` is the whole edit, and calls such as `httpx.Timeout(60.0, connect=5.0)` or `httpx.HTTPTransport(retries=1)` stay as they are. What does this one build?

**Mara:** Only a timeout.

**Dev:** Then there is a better route. The SDK re-exports `Timeout`, `DefaultHttpxClient`, `DefaultAsyncHttpxClient` and `DefaultAioHttpClient`. They are unchanged from 0.x and already sit on `httpx2`. They are the preferred option whenever they make the HTTP import unnecessary.

```python
from anthropic import Anthropic, Timeout

client = Anthropic(timeout=Timeout(60.0, connect=5.0))
```

**Mara:** Does the choice affect the manifest?

**Dev:** Yes. `anthropic` 1.x pulls in `httpx2` transitively, but any project module that imports it directly means it should be declared. The line is `httpx2>=2.0`, or you match what `anthropic` resolved and check with `pip index versions httpx2`.

**Mara:** Our old pin says `httpx>=0.27`. Can I rename it?

**Dev:** No. The fork has its own version numbers, starting at 2.0, so never carry the old specifier across.

**Mara:** The async worker uses `DefaultAioHttpClient()`, and we pin `httpx-aiohttp` for it.

**Dev:** If that client is the only reason for the pin, delete it. The aiohttp transport ships in the SDK now, and the `anthropic[aiohttp]` extra installs just `aiohttp`.